**"More models" and folded connectors in VS Code's new look**

"More models" became the entry under which older models were folded in the new look of Claude Code in VS Code, starting with version 2.1.334 on December 1, 2026. That release treated connectors similarly: claude.ai connectors you had never connected were folded behind a single row. Low, wide panels and questions also began showing more rows.